From the sequencing facility, a cancer biologist gets back one file, `filtered_feature_bc_matrix.h5`, that holds both her gene counts and her antibody counts. She needs them as two separate tables.

For CITE-seq output (RNA plus surface proteins) from 10x Genomics Cell Ranger, the totalVI reference in the scvi-tools skill of Anthropic's Bio-Research plugin reads the file with scanpy's `sc.read_10x_h5` and the argument `gex_only=False`. It then splits the features by the column `var['feature_types']`, where `'Antibody Capture'` marks protein and `'Gene Expression'` marks RNA:

```python
adata_rna = sc.read_10x_h5("filtered_feature_bc_matrix.h5", gex_only=False)

adata_protein = adata_rna[:, adata_rna.var['feature_types'] == 'Antibody Capture'].copy()
adata_rna = adata_rna[:, adata_rna.var['feature_types'] == 'Gene Expression'].copy()

print(f"RNA: {adata_rna.shape}")
print(f"Protein: {adata_protein.shape}")
```

The protein subset is taken first, since the next line overwrites `adata_rna` with genes only. The printed shapes show the size of each table.